**I administer our company's Claude account. Can I switch off Claude Docs, or let just a couple of departments have it?**

On Team and Enterprise plans, Owners and Primary Owners turn Claude Docs on or off in Organization settings > Artifacts. Restricting it to certain departments is an Enterprise capability: owners there can limit Claude Docs to specific groups with custom roles. As for the starting state, Claude Docs is on by default, with one timing detail for Enterprise plans, where it turns on by default on October 15, 2026, and owners can enable it earlier from the same settings page.